**Same prompt, fewer notes: check the effort level**

Two requests to Claude Sonnet 5.6 can share their tools and prompt yet differ in how many short status notes come back between tool calls. One known cause is the effort level: the request with higher effort gets fewer of these notes, which Claude Platform calls progress updates (beta). The relationship holds across the supported models: Claude Fable 5.2, 5.1 and 5, Claude Mythos 5.2 and 5.1, Claude Opus 5.6 and 5.5, and Claude Sonnet 5.6 and 5.5. Empty update blocks are a separate matter, because the default `display` value, `"omitted"`, returns no text for them.